Tracking competitors or industry news on a regular cadence, tidying a chosen folder periodically, and producing standup summaries from a connected project management tool are all repeating jobs that Claude can take over. So are a weekly summary built from Google Drive, spreadsheets, or connected tools, and a daily recap of the last 24 hours of Slack messages, Gmail emails, or calendar events. The Claude Cowork feature for these jobs is scheduled tasks, which can use the person's connected tools, skills, and installed plugins.